After every tool call, a genealogy app's code appends a note to the conversation: "About 40,000 tokens left, please hurry." The agent, running on Claude Opus 4.7, searches parish and census records, and the developer's hand-kept tally is only a rough guess.

Task budgets cover this need. Anthropic launched them in beta on Claude Opus 4.7 on April 16, 2026. A task budget was a token allowance for a full agentic loop, spanning thinking, tool calls, tool results, and output. Claude Opus 4.7 saw a running countdown of the budget and used it to prioritize work and finish gracefully as the budget was consumed.

The developer includes the `task-budgets-2026-03-13` beta header in the requests, gives the research job its budget, and drops the appended notes. The budget was advisory, so the app treats it as guidance that the model steers by.